**I have two goals for one Claude Managed Agents session, so I put two `user.define_outcome` events in `initial_events`. Got a 400. Why?**

A session create call allows only one. More than one `user.define_outcome` in the `initial_events` list returns 400, and no session is created. Check the remaining event too, because a `user.define_outcome` without a `rubric` also returns 400. With a single outcome event that includes its `rubric`, an outcome-driven session takes just the create call. There's no need to create the session first and send the event afterwards, and the session starts directly in `running`. The list may also contain `user.message` events, up to 50 events in total.